On the Claude API, the beta task budget is a token figure that a supported model can see while it works, so the model paces its own spending against it. That visibility explains why it is the budget control that brings cost per task down. The budget is advisory: it steers Claude and does not halt it when the number is reached. A developer should therefore check on the actual workload whether the model stays within the figure. Streaming is required, and some current models lack the feature.